**Q: I just started in medical billing and someone told me there's a way to look up where a healthcare claim stands from inside Claude. What is it, and do I need to sign up for anything?**

That sounds like Substrate Claim Status, a plugin listed in the Claude marketplace. Its listing describes the purpose in one line: "Check healthcare claim status without leaving Claude." You make the status inquiry in Claude, and the plugin returns the result there.

You do need something beyond Claude itself. A Substrate account is required to use the plugin, so adding it from the marketplace page with the "Add to Claude" button is only part of the setup. Ask your team whether it already has a Substrate account before you plan on using the plugin.